**Recognizing an object with `"type": "external_storage"`**

A Claude API JSON body whose `type` is `"external_storage"` describes a storage bucket in an organization's own cloud account. In Anthropic's example, `type` sits beside an `id`, the timestamps `created_at` and `updated_at`, a `display_name`, the nested objects `provider_config` and `status`, a `setup_template_version` and a `user_profile_id`. This body is a `BetaExternalStorage` object, and it is what the beta endpoint `GET /v1/organizations/external_storage/{external_storage_id}` (Get External Storage) sends back with status 200.